Rafael, a mobile developer, mutes any Slack channel that gets chatty. His team is considering a standing status report, and he asks how often it would interrupt him.

The optional `weather` skill in Anthropic's On-Call Kit (anthropics/oncall-kit) writes its full report to one linkable page. The channel gets a post only when a defined event fires: a new incident, trunk blocked or cleared, a health tier crossed, an incident's status, severity or ETA changed, or a staleness check-in. Silence is the common case, with a handful of posts a day in bad weather and near zero when it's sunny.

Conditions are summed up in four moods. Sunny means merge freely. Partly cloudy means some drag, still moving. Overcast means expect delays. Stormy means hold and read the report.